**Why Enterprise Agents Stall Between Prototype and Production**

Abby Sticha's article "How Anthropic's engineers turn ideas into AI agents," dated December 7, 2026, belongs to Anthropic's Notes from the Field series, in which forward deployed engineers and technical deployment leads pass on best practices from real customer deployments. It lays out the process that Anthropic's forward deployed engineering (FDE) team runs with customers to take a single agent from idea to production, so that enterprises can run that process with their own technical and business teams.

The FDE team starts from an imbalance. An enterprise team can build a working agent prototype in days, but in the FDE team's experience production takes much longer, especially in regulated industries. Most of that time goes to the work around the agent rather than to the agent itself. The working team needs access to the systems the agent reads from and writes to, time from subject matter experts to review whether outputs are right, and sign-off from the risk and compliance stakeholders who own the outcome if something goes wrong.

Setbacks tend to repeat because stakeholder groups often expect different things of the agent and want different evidence before it goes live. Issues therefore surface late: gaps in data access, a moving acceptance bar, a first security review the week before go-live. A repeatable playbook lets the team anticipate those steps and keep momentum toward production.

The FDE team's playbook has five phases and 13 steps. The phases are Prioritize the use case; Discover and design; Build, evaluate, and prove it in production; Go live; and Sustain. Each new use case starts again at Step 1 on the same platform.